**`run_tools_eagerly` and calls that can't be taken back**

`run_tools_eagerly` (TypeScript: `runToolsEagerly`) lets the tool runner in Anthropic's Python and TypeScript SDKs begin a browser or computer toolset call (beta) while Claude's response is still streaming. Once such a call has started, it can't be withdrawn. The response might then be cut off, for instance at `max_tokens`, or your loop might stop early. In either case the action takes place anyway, and its result is never read by Claude.